**Worked example: stuck controls and mismatched tiles in a Zoom Video SDK iOS app**

Suppose that an iOS app built on the Zoom Video SDK joins a session without errors, yet its media controls appear stuck and its video tiles no longer match the people in the session. The Zoom plugin, a partner-built Claude plugin in Anthropic's knowledge-work-plugins GitHub repository, has a guide for such cases at `partner-built/zoom-plugin/skills/video-sdk/ios/troubleshooting/common-issues.md`. Of the guide's four problem areas, two do not apply to this app: join failures with token or auth errors, and build or runtime binary issues. The two that remain are stuck media controls and desync of the participant list or video tiles.

The developer begins with the controls. A delegate is the object in the app that receives callbacks from the SDK, and the guide's advice is to verify the sequencing of those delegate callbacks along with the app's state transitions. It also has the developer confirm that the permission prompts for the camera and the microphone were accepted.

Next come the tiles. In this example the app draws its participant list from an array that it cached earlier. The guide's instruction for this symptom reads: "Rebuild UI from delegate events, not cached arrays only." The developer therefore changes the list and the tiles so that delegate events drive them. The guide names two further situations that the app has to handle: a reconnect, and the app's transitions between foreground and background.

Both fixes involve the delegate and the app's changes of state. For the controls, the guide asks whether callbacks and transitions come in the right sequence. For the tiles, it asks whether the interface is rebuilt from events.